**Q: A colleague told me Claude's admin surveys only pop up in chat. Most of my team works in Cowork, so would they miss it?**

Your colleague is mistaken. While creating a survey in Analytics > Surveys, you choose where it appears, and there are three options: Cowork, Chat, or both. For a team that mostly works in Cowork, select Cowork or both. Users then get the survey as a small card, shown between tasks in Cowork or after a reply in chat. The feature is in beta for Claude Enterprise plans, and organizations using customer-managed encryption keys (CMEK) can't use it during the beta.